An animal shelter's adoption site pulls a pet's name out of intake notes. Its Python code wraps parsing in a broad `try` block and hopes for the best.

With structured outputs on the Claude API, `stop_reason` is the signal to check. Parse JSON output only on `end_turn`. Parse a strict tool's input (a tool with `strict: true`) and run tools only on `tool_use`. With any other value, such as `max_tokens` or `refusal`, the output might not match the schema.

```python
import json
import anthropic

client = anthropic.Anthropic()
response = client.messages.create(
    model="claude-opus-5-6",
    max_tokens=1024,
    messages=[{"role": "user", "content": "Extract the name: Biscuit, a beagle, arrived Monday."}],
    output_config={
        "format": {
            "type": "json_schema",
            "schema": {
                "type": "object",
                "properties": {"name": {"type": "string"}},
                "required": ["name"],
                "additionalProperties": False,
            },
        }
    },
)

if response.stop_reason == "end_turn":
    texts = [block.text for block in response.content if block.type == "text"]
    print(json.loads(texts[-1])["name"])
else:
    print(f"No usable output: {response.stop_reason}")
```